# Review notes on a plan to release the quickstart dice server

**Proposal under review.** A developer completed the "Build your first MCP server for Claude" quickstart, which produces a JavaScript MCP server (a program offering tools that Claude can call) with one tool, `roll_dice`. The plan reads: "Swap in our product's tools, keep everything else, and tell teammates on claude.ai to add `http://localhost:3000/mcp`."

**Comment 1: the address.** That URL will not work for teammates. An MCP server is used on claude.ai, in the Claude desktop and mobile apps, or in Cowork by hosting it at a public HTTPS URL, which people then add as a connector. The plan needs a hosting step and the URL that results from it.

**Comment 2: no sign-in (blocking).** "Keep everything else" preserves the quickstart server's open access. It has no authentication, and whoever can reach it can call its tools. Add sign-in before real users connect. With the product's tools on a public URL, the server as written would run them for any caller.

**Comment 3: design against the client.** The quickstart is a minimal server built to show the pieces working. A real server should be planned around what Claude's client supports. Please cover at least authentication, result size limits, and timeouts in the design, and check each of the new tools against them.

**Comment 4: discovery.** Sharing a URL reaches only the people who receive it. If the goal grows to letting people find the server in Claude, it has to be submitted for review so that it can be published to the directory. The plan should say whether that is intended.

**Status.** Changes requested: hosting at a public HTTPS URL, authentication, and a design pass on client support.